The interview guide in Anthropic's launch-your-agent skill separates two kinds of credentialed input for Claude Managed Agents. The first is a SaaS product behind a login that has a remote MCP (Model Context Protocol) server, such as Slack, Linear, Notion or GitHub. It maps to three pieces: an `mcp_servers` entry, an `mcp_toolset`, and a Vault credential of type `mcp_oauth` or `static_bearer`. The second is any API or CLI keyed by an API key, such as the founder's own backend, Stripe or Airtable. It maps to a Vault `environment_variable` credential, with host allowlisting set on that credential.